The `external` block of `values.yaml` names the Secrets that Anthropic's MCP tunnel Helm chart (research preview on Claude Platform) reads in manual mode. `tunnelTokenSecretName` points to a Secret with the key `tunnel-token`, holding the token from the Claude Console. `serverCertSecretName` points to one with the keys `tls.crt` and `tls.key`. Any Secret names can be used, while the keys are fixed.

```yaml
external:
  tunnelTokenSecretName: mcp-tunnel-token   # must contain key: tunnel-token
  serverCertSecretName: mcp-tunnel-cert     # must contain keys: tls.crt, tls.key
```